A data analyst named Lucía added a handy speed option to the Claude Code slash command she distributes, yet few people seem to know it exists. Front-loading every option into the output would bury the result they came for.

The marketplace-considerations reference of the command-development skill (plugin-dev plugin, in anthropics/claude-plugins-official) describes progressive feature discovery: the command does its main work first and then shows a tip pointing to a further option. In the sample, the option is a `--fast` flag, and the tip also points to a `tips` argument for more:

```markdown
[Main functionality...]

---

💡 TIP: Did you know?

You can speed up this command with the --fast flag:
  /command --fast [args]

For more tips: /command tips
```

Here `/command` stands in for the real command name and `--fast` is only the sample's option. Lucía would substitute her own command and flag, keeping the tip below the main output.